A nightly job that Tomasz maintains re-fetches a large list file every run, just in case Anthropic published a newer one. Most nights nothing has changed, and he wants a cheap check first.

The List Eligibility Lists endpoint of the Claude API (beta, callable only by platforms that Anthropic has approved for it) answers that question with one small request. Versions of an eligibility list are returned newest first, so `limit=1` yields only the latest. Every version gets a new `id`, which means a different `id` signals a changed list.

```bash
curl -G https://api.anthropic.com/v1/user_profiles/eligibility_lists \
    -H 'anthropic-version: 2026-10-21' \
    -H 'anthropic-beta: platform-efs-attestation-2026-11-05' \
    -H "Authorization: Bearer $ANTHROPIC_API_KEY" \
    -d 'policy=efs_edc_20261119' \
    -d 'limit=1'
```

Tomasz stores the `id` of the version he holds and compares it with the `id` in the returned `data` item. When they match, the job skips its update.